`output_format` given as a dict has two failure modes in the `anthropic` Python SDK 1.x, depending on the method. On `beta.messages.create()`, on `beta.messages.count_tokens()` and in batch params, the parameter has been removed altogether. On `messages.stream()`, `beta.messages.stream()` and `messages.count_tokens()`, the parameter survives for class values, and a dict triggers `TypeError`. One edit covers both groups: pass the schema as `output_config={"format": {...}}`.

```python
# TypeError in 1.x: the parameter exists, but not for a dict
client.messages.stream(..., output_format={"type": "json_schema", "schema": Order.model_json_schema()})
```